A data engineer at a retail analytics firm, Diego, maintains a C# batch job that tags product reviews. His manager wants the job to use Claude on Vertex AI. Diego searches Anthropic's C# repository for a package with "VertexAI" in its name and comes up empty.

The package exists under a shorter name: `Anthropic.Vertex`. It is the Vertex AI provider of the Anthropic C# SDK, where a provider is a package tied to one platform. Diego finds it in the anthropics/anthropic-sdk-csharp workspace, the repository that also holds the core `Anthropic` package.

A neighbouring name could mislead him. `Anthropic.GoogleCloud` is in the same workspace, but that package is the Google Cloud provider, listed separately from the Vertex AI one. When Diego later needs release notes or version history, he reads the changelog maintained by `Anthropic.Vertex` itself.